An on-call engineer at a code review startup gets paged whenever one of an agent's threads shuts down. Most pages turn out to be false alarms: the review finished without trouble.

The alert fires on `session.thread_status_terminated`, a Claude Managed Agents (beta) event meaning that a session thread terminated and accepts no further input. An unrecoverable error is one cause, but there are ordinary ones too. Archiving a thread terminates it. An advisor thread terminates when its consultation ends. The server also archives a workflow run's threads itself, so those threads can terminate without any action from the application.

The event reliably tells the application to stop directing input to that thread. It does not establish a failure on its own, so the paging rule needs more evidence, such as `session.error`, the event that reports processing errors.